A logistics team wanted tougher tests for its delivery-scheduling assistant on the Claude API. They rewrote simple questions with double negatives and buried the actual request mid-paragraph. Scores fell, and they called the new set "hard mode."

An eval audit would question that label, because difficulty should come from the problem and not from the prompt's wording. When hard-looking cases are merely worded obscurely, the score measures prompt-deciphering. It says little about scheduling.

The fix is to state the problem plainly and let the problem itself be hard. During a close read of sampled cases, ask of each difficult one whether it would stay difficult once written clearly. For this assistant, a sound hard case might list several trucks, overlapping delivery windows and weight limits in clear sentences, so that the challenge lies in satisfying the constraints.